**How a member links Slack and confirms that it worked**

A button that reads **Disconnect** where **Connect** used to be is the sign that a member's Slack connection in claude.ai succeeded. To get there, once an Owner has enabled the Slack connector for a Team or Enterprise organization, the member locates **Slack** among the connectors and chooses **Connect**. That list is at **Customize > Connectors** (claude.ai/customize/connectors), part of **Customize**, the page where claude.ai keeps connectors, skills, and plugins.